A Claude service or feature that a member cannot reach in a work account may have been restricted by the employer. Organizations are free to limit certain functionality, because deciding which services and features members can access is up to them. This control applies to Team and Enterprise plans, the two plans Anthropic groups under the name Claude for Work.